Every Monday, a community newsletter's developer wants an agent to look through local event websites and draft the week's listings. Right now a timer on her laptop kicks off the job, and it gets skipped whenever the lid is closed.

Claude Managed Agents, Anthropic's beta agent harness that runs in managed infrastructure, supports scheduled execution. The feature is called scheduled deployments, and it provides recurring agent runs on a cron schedule, a time pattern such as once a week.

The developer defines an agent with its model, a system prompt about the listings and its tools, and configures an environment for where the agent runs. She then uses a scheduled deployment with a weekly cron schedule in place of the laptop timer. Claude can browse the web in the managed environment, which covers reading the event sites.